Kenji maintains the mail tooling for a small law office and wants code to run whenever a paralegal tags a message. He copied a script written for incoming mail, and it reads `email.subject` straight from the first argument, which does not match what a tagging event delivers.

The email-agent demo in anthropics/claude-agent-sdk-demos defines `email_labeled`, triggered when a label is added to an email. Listeners there are TypeScript files exporting `config` and `handler`. Where `email_received` passes a bare `Email`, this event passes `{ email: Email, label: string }` along with a `ListenerContext`. The message is at `data.email`, and the label that was added is at `data.label`.

```typescript
export const config: ListenerConfig = {
  id: "label_notice",
  name: "Label Notice",
  enabled: true,
  event: "email_labeled"
};

export async function handler(
  data: { email: Email, label: string },
  context: ListenerContext
): Promise<void> {
  await context.notify(`${data.label}: ${data.email.subject}`);
}
```

Kenji changes `email.subject` to `data.email.subject` throughout his handler.